An AWS administrator, Kwame, attached the standard Claude Code IAM policy to a role months ago. It allows `bedrock:InvokeModel`, `bedrock:InvokeModelWithResponseStream`, `bedrock:ListInferenceProfiles` and `bedrock:GetInferenceProfile`. Now a developer wants to move to the other Bedrock endpoint, the one that uses Anthropic's native API shape, and Kwame assumes the role is ready as it stands.

It isn't. That endpoint is called Mantle, and it defines separate IAM actions that begin with `bedrock-mantle:`. Nothing under the `bedrock:` prefix covers them. For Claude Code to work with Mantle, Kwame grants the IAM identity two actions:

- `bedrock-mantle:CreateInference`, which permits inference
- `bedrock-mantle:CountTokens`, which permits token counting

The AWS credentials themselves stay the same as for Amazon Bedrock, so the change is limited to permissions. AWS's service authorization reference lists every Mantle action if he needs to review the full set.